**Still deciding between a cloud environment and hosting the sandbox ourselves. Does that choice affect how we hand API keys to the agent?**

Yes, for one credential type. Claude Managed Agents (beta) vaults offer `environment_variable` credentials, where the sandbox holds an opaque placeholder and the real secret is substituted into outbound requests at egress, as traffic leaves the sandbox. That substitution requires Anthropic-managed egress, so `environment_variable` credentials are not supported with self-hosted sandboxes. If your design depends on storing something like `NOTION_API_KEY` in a vault this way, choose a `cloud` environment, where tools run on an Anthropic-run container. If you choose `self_hosted`, plan without this credential type.